The Messages API can call MCP servers that are exposed through an MCP tunnel on Claude Platform. An MCP tunnel, in research preview, routes traffic to MCP servers running in your private network without hosting them. Once the tunnel stack is running in that network, the servers you could add to an agent while creating a Claude Managed Agents session are the same ones available from the Messages API instead.